**Look-alike pairs in the Inference hooks settings**

Several labels in Inference hooks, the Claude Enterprise feature that asks an AI security server for an allow or deny verdict before Claude processes content, are easy to confuse.

**An allow verdict and Allow the request.** The first is the server's answer about one item. The second is a **Mode** option under **Failure handling** that fails open: requests reach the model uninspected while the server is unreachable or verdicts time out. With **Enforce verdicts** on, a deny still blocks under it.

**Block the request and Shadow mode.** Both sit in the three-option **Mode** dropdown. **Block the request** is a failure policy that fails closed, stopping inference when no verdict can be delivered. **Shadow mode** is for rollout and isn't a failure policy.

**Saved values and form values.** **Test connection** sends its synthetic prompt to the URL and headers currently in the form, so re-enter stored header values first. Success shows the verdict, exposing a deny-everything default before enforcement, and the round-trip time of that request on a new connection, handshake included.

**"Private or internal IP" and "Transport error".** The former means the URL's host is a private or internal IP address, an IPv6 address, or `localhost`. The latter covers failed DNS resolution, TLS handshake, or connection, plus a hostname that resolves to a private address. "URL rejected" is a failed structural check, fixed by using `https://` on port 443.

**"Non-200 status" and "Unparseable response".** In both the server responded. One has the wrong status (verdicts require HTTP 200, and redirects aren't followed), and the other has a body that isn't a valid verdict. "Timeout" means no verdict came in time.